Priya, a QA engineer, sees an automated pull request that says "Fixes SHOP-1A", but the matching error in her tracker shows no link to it.

In the Sentry autofix quickstart (anthropics/claude-quickstarts), the line alone isn't enough. The GitHub integration has to be added to the Sentry organization, and the repository has to be added to that integration. That connection is what makes a `Fixes SHOP-1A` line link the pull request to the issue.

While checking the Sentry side, Priya confirms two values that live in different places. The slug of the Sentry project, either a new Node project or an existing one, goes in the quickstart's `.env` as `SENTRY_PROJECT`. The project's DSN goes in the demo app's environment as `SENTRY_DSN`.